Preventing deletion of environments on Claude Platform on AWS does not prevent archiving them. An AWS IAM deny on `aws-external-anthropic:Delete*` stops `DELETE /v1/environments/{id}` while leaving `POST /v1/environments/{id}/archive` unblocked, since each route has its own action. A complete block on writes under `/v1/environments` must also reach creation (`POST /v1/environments`), updates (`POST /v1/environments/{id}`) and work item processing. The five actions to deny are:

```text
aws-external-anthropic:CreateEnvironment
aws-external-anthropic:UpdateEnvironment
aws-external-anthropic:ArchiveEnvironment
aws-external-anthropic:DeleteEnvironment
aws-external-anthropic:ProcessEnvironmentWork
```